# Questions and answers: managing MCP activity in a Claude Code terminal session

**Several of my MCP servers failed. Can I retry them together?**
Yes. Type `/mcp reconnect all` at the Claude Code prompt in an interactive terminal session. It retries each Model Context Protocol (MCP) server that failed or needs authentication, and it is available from Claude Code v2.1.284.

**A slow tool call moved to the background. How do I follow it?**
Run `/tasks`. An MCP call in the main conversation becomes a background task after two minutes, and `/tasks` is where you watch or stop it.

**Does stopping that task cancel the work?**
Not necessarily. Claude won't receive the result, but the server may still finish the job.

**What happens to it when I exit?**
The background task ends with the session. MCP tasks, which are long jobs run by the server itself, keep running when the server is remote.

**How do I end an MCP event subscription?**
MCP events are a public beta feature (Claude Code v2.1.345 or later) in which Claude starts work when a server's event arrives. There are four ways to end a subscription:

- Ask Claude to stop it.
- Open `/tasks`, select the subscription, and press `x`.
- Run `/clear`.
- Exit Claude Code.

**Claude went quiet on events while I was away. Why?**
Claude Code limits unattended activity: after 20 responses without a message from you, Claude stops responding to events. Sending a message resumes it.